# Review notes on a draft Claude Team to Enterprise migration plan

An IT lead drafted a plan for upgrading a Claude Team organization to the Enterprise plan. A colleague's comments follow each line.

**Draft: "Leave our Team spend limit as it is."**
Consider increasing it before the go-live date. When the org-level spend limit is reached, all users lose access immediately, and access comes back only when the limit is raised or the new month begins.

**Draft: "Allow ten minutes for domain verification."**
Many DNS changes do take effect within 10 minutes, but global propagation needs an allowance of 24–48 hours.

**Draft: "Turn on single sign-on (SSO) quietly during the workday."**
Tell people first. Existing users are forced to log out and log back in once SSO is turned on.

**Draft: "Directory changes will show up instantly through SCIM provisioning."**
The delay depends on the identity provider. Microsoft Entra ID pushes changes approximately every 40 minutes, while Okta syncs more frequently.

**Draft: "Someone will set up groups later."**
Name an Owner or Primary Owner for this. After the migration to Enterprise, those roles can configure role-based permissions: custom roles, groups and group spend limits.

**Draft: "Work out how to get extra seats for new hires."**
This is self-serve after initial setup. An Owner or Primary Owner opens Organization settings > Organization and access, finds Total seats and clicks "Manage."